**Q: We already registered a desktop client app in Entra for the remote Microsoft 365 connector. To save time, can I add Graph permissions to it and use it for the local connector too?**

No. The local Microsoft 365 connector in Claude Desktop on 3P needs its own Microsoft Entra public client app, dedicated to local mode.

The remote connector's desktop client app is consented only for the connector's own scope, so its tokens can reach the connector service and nothing else. Local mode calls Microsoft Graph from the device and needs Graph permissions directly. If you added those permissions to the remote connector app's client ID, any token issued for that client ID could read Microsoft 365 data directly, tenant-wide. Leave the existing registration as it is and register a separate app.